Claude Opus 5 has thinking on by default. When an Anthropic PHP SDK request to this model omits the `thinking:` argument, it runs adaptive thinking, the mode in which the model decides when and how much to think. Sending `thinking: ['type' => 'adaptive']` explicitly is equivalent. Opus 4.8 and Opus 4.7 treat the omission differently: on those two models, a request without `thinking:` gets no thinking.